Kenji, a product designer, reports that Claude Desktop isn't picking up the company's setup from the Claude apps gateway. The IT administrator, Zanele, would rather find the cause on the server than work through screenshots of his laptop.

The gateway writes audit events to stderr as single-line JSON, and one of them covers this case. `desktop_bootstrap.denied` records a rejected Claude Desktop bootstrap fetch, the request tied to the `bootstrapUrl` setting. The event includes the user's identity, so Zanele can look for Kenji's record in her log aggregator.

It also includes the reason, which is one of three values: `not_configured`, `policy_not_opted_in`, or `no_policy_matched`. A separate event, `desktop_bootstrap.serve`, also appears among the gateway's audit events, so she filters on the full name `desktop_bootstrap.denied` to see the rejections.